Helm releases aren't used in the cluster that runs a shipping port's berth-scheduling software, and neither is Argo CD. Operators apply YAML files. They'd like Claude Enterprise to reach their scheduling MCP server anyway.

An MCP tunnel stack can be deployed from `rendered.yaml`, the manifests that `helm template` produces from the verified chart. Apply the file directly or through Kustomize, then watch the rollout:

```bash
kubectl apply -f rendered.yaml
kubectl -n mcp-tunnel rollout status deployment/mcp-tunnel
```

This route fixes the certificate choice: `kubectl apply` and Kustomize need the **Your own server certificate** option. The operators create a dedicated certificate authority, issue the server certificate from it, and name its Secret in `values.yaml` as `certificates.serverCertSecret` before rendering. Such a deployment has no setup component or renewal job, so they renew the certificate themselves before it expires.